`page.chars` in the Python library pdfplumber gives every character on a PDF page, each with its `text` and coordinates such as `x0` and `y0`. A related method, `page.within_bbox(...)`, takes a bounding box ordered as (left, top, right, bottom), and calling `.extract_text()` on the result returns only the text inside that box. Both appear in the pdf skill's REFERENCE.md in Anthropic's anthropics/skills repository.

```python
import pdfplumber

with pdfplumber.open("document.pdf") as pdf:
    page = pdf.pages[0]
    chars = page.chars
    for char in chars[:10]:  # First 10 characters
        print(f"Char: '{char['text']}' at x:{char['x0']:.1f} y:{char['y0']:.1f}")
    bbox_text = page.within_bbox((100, 100, 400, 200)).extract_text()
```